Continuity is the goal when raw conversation history may become inaccessible and a summary takes its place. A prompt built on that idea treats the conversation so far as a partial transcript of the initial task and tells Claude: "Write down anything that would be helpful, including the state, next steps, learnings etc." It closes by requiring a `<summary></summary>` block. That text is one of the default summarization prompts, which differ by model, used by threshold compaction in the Claude Messages API (beta, `compact_20260112` edit, header `compact-2026-01-12`).